**The reviewers ran on whatever model was open**

Lucía coordinates a migration for a medical scheduling product. Reading a session afterward, she notices that nobody set a model for the reviewers of the cleanup fixes, so they used the session's default. She asks whether that matters.

It does under the post-parity burndown prompt, `prompts/06-post-parity.md`, in Anthropic's Claude Code Migration Kit. That prompt requires reviewers to run on the model given in its `[reviewer model]` placeholder. The value comes from the Model plan signed off at the feasibility gate.

The prompt covers her case directly: "inheriting the session default is a deviation; log it." What happened in Lucía's session therefore has to be logged as a deviation from the plan. For later runs, she checks that `[reviewer model]` holds the model named in the Model plan and that the reviewers run on it.